A Linux hobbyist uses foot as his terminal. When he presses Shift+Enter in the Claude Code CLI, the prompt is sent instead of gaining a new line, and he starts hunting for a setting to change in foot.

He should check his Claude Code version first. Besides the terminals where Shift+Enter always works out of the box, such as Ghostty and Kitty, other terminals that support the kitty keyboard protocol handle it without setup too. That group includes foot and Alacritty 0.16 or later. The condition is that Claude Code must be v2.1.269 or later.

With a recent enough Claude Code, Shift+Enter inserts a newline in foot with no terminal changes. Alacritty before 0.16 is a separate case that needs `/terminal-setup` run once, and running inside tmux also requires tmux configuration. In the meantime, Ctrl+J adds a line break anywhere.